**What happens on the wire when someone clicks Forget for a Hardware Buddy device, and what does my firmware owe in response?**

The Claude desktop app sends the `unpair` command when the user clicks **Forget**. Your device should handle it by erasing its stored Bluetooth LE bonds, so that the next pairing shows a fresh passkey. It also acknowledges the command like any other in the Hardware Buddy protocol, echoing the command name in `ack`:

```
desktop:  {"cmd":"unpair"}
device:   {"ack":"unpair","ok":true}
```

The `unpair` command is one of two protocol hooks tied to pairing. The other is the `"sec"` field in the status ack's `data`, which reports whether the link is encrypted.